**Quick sanity check: 2 million tokens in and 200,000 tokens out on Claude Mythos 5.1. What's the bill, and does batching only discount the input side?**

At base rates that workload costs $30. Claude Mythos 5.1 is priced at $10 per million input tokens and $50 per million output tokens, so the input comes to $20 (2 × $10) and the output to $10 (0.2 × $50).

Batching discounts both sides. Batch API requests are 50% off input and output alike, which works out to $5 and $25 per million tokens. The same workload submitted through the Batch API would cost $15. Claude Mythos 5.1 is limited to organizations verified through Anthropic's verification programs.